When Claude Opus 5.6 gives a rough guess of how long something will take, it draws on a figure for its own approximate writing speed. That figure reaches the model through a short note that the API places in the system prompt. A request that contains only user messages and no system prompt still carries this writing-speed note. Searching the request parameters for an off switch turns up nothing, as none of them removes it.